Citations, a Claude API feature, support the "use sources you control" guardrail for non-promptable offerings, which are offerings whose limits the product enforces. The guardrail applies when the product replies in sentences. Claude is made to answer only from your own content, and each reply is checked against that content with citations. The check happens before the reply is displayed to the end customer.